Cursors in the Compliance API Activity Feed (`GET /v1/compliance/activities`) come in two pairs, each made of a response field and a request parameter:

```text
newer activities:  before_id = saved first_id
backfill:          after_id  = saved last_id
```

`first_id`, sent back unchanged as `before_id`, returns activities newer than the saved cursor and serves incremental reads. `last_id`, sent as `after_id`, walks the opposite way for a backfill. In an incremental read, page until `has_more` is `false` and persist the `first_id` of that final response.